**I called the workspace rate limits endpoint on the Claude API expecting a full list of everything that limits my workspace, but lots of groups are missing. Is it broken?**

It is behaving as designed. List Workspace Rate Limits (`GET /v1/organizations/workspaces/{workspace_id}/rate_limits`) has a query parameter named `include_inherited`, and its default is `false`. With that default, the response covers only the groups and limiter types for which a workspace-level override exists. A group with no override is left out, and inside a group that does appear, limiter types without an override are left out too. To see the values the workspace inherits from the organization as well, repeat the request with `include_inherited=true`.